**Language IDs for `SetMeetingSpokenLanguage()` and `SetTranslationLanguage()`**

`SetMeetingSpokenLanguage()` and `SetTranslationLanguage()`, methods of `IClosedCaptionController` in the Windows Zoom Meeting SDK, each take an integer language ID. The captions guide in the Zoom plugin (anthropics/knowledge-work-plugins) gives these common IDs: 0 is English, 1 is Chinese (Simplified), 2 is Japanese, 3 is German, 4 is French, 5 is Russian, 6 is Portuguese, 7 is Spanish and 8 is Korean. In the example below, `g_captionController` points to the controller, the spoken language is English and the translation language is Chinese.

```cpp
err = g_captionController->SetMeetingSpokenLanguage(0);
err = g_captionController->SetTranslationLanguage(1);
```